**Q: I heard Jamf built some kind of AI adoption dashboard with Claude. What went into it, and how long did it take?**

According to Anthropic's case study on Jamf, the Apple device management and security company, Jamf's AI program team used Claude to build an interactive department scorecard. It processes data from Okta, the company's learning management system, usage reports, and Jira into a self-contained HTML dashboard. The build took roughly eight hours. The alternative would have been an engineering ticket and an estimated two to four weeks of development. At the time of the case study, all 16 of Jamf's department leaders reviewed the scorecard weekly.